Ten minutes is how long a non-streaming Claude API call runs in the Anthropic Ruby SDK before it times out, unless the developer picks another limit. An application that wants to give up sooner has two places to say so, both measured in seconds. To cap one call to `anthropic.messages.create` at five seconds, add `request_options: {timeout: 5}` to its arguments. For a 20-second default across every request from a client, build it as follows:

```ruby
anthropic = Anthropic::Client.new(timeout: 20)
```

The option is named `timeout` in both places.